**Troubleshooting: Expected Coverage Is Missing After Approval Through a Vendor**

These entries apply to a company that uses Claude in a software vendor's product and was approved by Anthropic after applying from that vendor's link.

*The data retention exemption does not apply.* The exemption lets Covered Models, the models that require data retention, run under the vendor's Legacy zero data retention (Legacy ZDR). It depends on two conditions on the vendor's side. The vendor must have Legacy ZDR, and it must have completed its own steps with Anthropic. If either is missing, the exemption does not apply.

*Cyber Verification Program requests are not exempt.* This is a stated limit: the data retention exemption doesn't cover them. Enterprise Frontier Safeguards (EFS, in beta) has a separate rule, and it can be combined with the Cyber Verification Program.

*Requests do not get EFS.* Requests through a vendor get EFS only if that vendor supports it. EFS also can't be combined with some Anthropic access programs, which is why applicants should tell their Anthropic account team or Anthropic support which programs their organizations use.

*Enterprise Data Controls does not seem to apply.* Requests sent through a vendor fall outside Enterprise Data Controls.

*The team assumed that the vendor would hold the bucket or review Safety Cases.* With EFS through a vendor, the customer holds its own bucket and key, and the vendor helps with the setup. Reviewing each Safety Case is the job of the customer's team.